Viewing team chat messages across all users in Zoom, instead of only the current user's, calls for the classic OAuth scope `chat_message:read:admin`. With it come the APIs for getting a message or a forwarded message, retrieving a thread, and listing a user's chat messages and chat sessions. Listing reminders, bookmarks or scheduled messages is absent from its API list; those three appear under `chat_message:read`. This comparison follows `classic-scopes.md` in the oauth skill of the Zoom plugin for Claude (anthropics/knowledge-work-plugins).